Sending the same `anthropic-beta` header as before does not settle whether a restricted beta is usable after a move to Claude Models on Google Cloud (Anthropic managed). The header works as it does on the Claude API, but calls now belong to the organization created during setup. If the company's older Anthropic organization was the one chosen, that new organization must get matching access itself. This applies to any beta limited to selected organizations.